Before marking an investigation done in your own tracker, you may want evidence that your findings reached Anthropic. In Enterprise Frontier Safeguards (beta), open the rewritten Safety Case file in your Case bucket, the file in which Anthropic requested the investigation, and look past the `closed` status to the reason given for it. Receipt is confirmed when `status.reason.type` holds the value `responded`. Finding `null` in `status.reason` instead leaves the question unsettled, since Anthropic may have your response anyway.